Some errors in Claude Managed Agents can be retried. After one of these, the session is (re)scheduled and waits, ready to be picked up by the orchestration system, with `running` as the next stage in its lifecycle. The error itself is reported as a `session.error` event in the stream, while the status field describes this ready-for-pickup state. A developer who fetches the session at that moment sees the status `rescheduling`.